**Q: Setup steps for tool search in the Claude API? Short version, please.**

There are two steps. First, mark each tool definition that you want held back with this setting:

```
defer_loading: true
```

Second, add a tool search tool, which is what Claude uses to discover the deferred tools.

After that, the marked definitions stay out of the context window until Claude asks for them. An agent with 50 tool schemas, for example, no longer loads all 50 into context upfront. Claude discovers the ones it needs on demand as the task calls for them. Each lookup costs one extra turn, a small latency price for a much lower baseline context usage.